An organization using Enterprise Frontier Safeguards with a bucket of its own should expect both writes and reads from Anthropic's systems on that bucket. The reads exist so that Anthropic can run its automated safety monitoring, which looks for misuse in prompts and responses. What gets written and later read back is called Sealed Safety Data, and the setup that keeps it in the organization's bucket is known as customer-owned storage.